**Q: I missed Code w/ Claude 2026 in San Francisco, and a coworker mentioned a session named "The capability curve". I figured it was a hands-on tutorial for one particular Claude feature. Have I got that right?**

The session's description points to something broader than a single feature. "The capability curve", given by Anthropic's Alex Albert on May 6, 2026, at Code w/ Claude 2026 San Francisco, was billed with the premise that "Frontier models are getting more capable, fast." From that starting point, the description named two subjects: where the curve of model capability is going, and what that direction means for developers building on Claude. Code w/ Claude is Anthropic's developer conference.